To begin an OAuth flow with a third-party service, a Model Context Protocol (MCP) server hands the client a link capable of starting that authorization. The message carrying the link is a URL mode elicitation request, the elicitation type that sends users to an external address. A server that needs to encode details about the elicitation request and the user can add them in an accompanying value, which the MCP 2026-07-28 specification names `requestState`. Including it is optional, so a server with no such need can leave it out.